# Admin runbook: unexpected models pass the Claude Code allowlist

Use this checklist when developers can select a model that your `availableModels` list, the Claude Code setting that restricts model selection, was meant to exclude.

**Opus 5.5 is selectable although only `"claude-opus-5"` is listed.** This is the default behavior: an ID entry also permits later versions that extend it. Block the single version with `deniedModels` (managed settings only, Claude Code v2.1.283 or later), or set `availableModelsMatch` so that each ID entry permits only the version it names.

**`availableModelsMatch` seems to be ignored.** The key takes `"prefix"` (the default, which permits a version plus any ID extending it with another segment) or `"exact"` (which permits Opus 5 but not `claude-opus-5-5` for the entry `"claude-opus-5"`). Verify two things. Claude Code must be v2.1.283 or later, and the key must be in managed settings. In user, project or local settings, or in `--settings`, Claude Code warns and disregards it.

**With `"exact"`, a dated ID still works.** That is expected. The entry `"claude-opus-4-5"` also covers `claude-opus-4-5-20251101`.

**With `"exact"`, every Opus version is allowed.** Look for the family alias `"opus"`. An alias keeps permitting its entire family unless some other entry names a model in that family.

**With `"exact"`, some entries do nothing.** Claude Code ignores `best`, `opusplan` and `default` in the list.

**With `"exact"`, Default isn't restricted.** The Default option is limited to listed models whenever the list names at least one model or family, so check that it contains such an entry.